A server's resource list can be split into pages in the Model Context Protocol (MCP), version 2026-07-28. To mark where a page ended, the `resources/list` result may include an opaque token that stands for the position just after the final item returned. Whenever a client sees that token, further resources may remain to be listed. The optional string field holding it in `ListResourcesResult` is `nextCursor`.